**Q: I've used Find Your Great for a while and I want Claude to explain why I got a particular score, not just repeat the number. Which permission does that need?**

Grant the Career Signals scope. It is one of six data categories that the Find Your Great connector lets you grant to Claude on the consent screen. Career Signals covers your evaluations, your scores against your level and the reasoning behind them. It also includes the written day, week and month summaries, along with the dated evidence that each score rests on. With that scope, Claude has read-only access to the score, the reasoning for it and the evidence supporting it.